**I just installed Claude Code and I'm tempted to throw our big architecture overhaul at it. What would you try first?**

Begin with something smaller. Anthropic's article on agentic coding recommends starting Claude Code on modest tasks so that you build confidence, and it offers three examples: adding error handling to an API endpoint, refactoring a complex component, or writing tests for code that isn't yet covered. Bigger work comes afterward. The article expects that, as you experience the tool's capabilities firsthand, you'll naturally expand to more complex operations such as cross-cutting refactors and architectural improvements, which is where your overhaul belongs.